An operations lead at a logistics firm uses Claude every day to draft plans and summaries. Her frustration is that each conversation starts without any knowledge of her company, so she pastes in background by hand. She wants to know whether something in the Claude marketplace can supply that background.

Glean is listed there as a connector for this purpose. Its tagline reads "Bring enterprise context to Claude and your AI tools." The connection runs through Glean's Remote MCP server, which is the component that carries the company's context to the assistant. The listing names Claude and also other AI tools, so the server is not presented as serving Claude alone. To start, she opens the Glean listing in the Claude marketplace and uses its "Add to Claude" link, which opens in a new tab.